A regional bicycle insurer has two developers and an inbox full of customers asking what their policy covers and how much a new one would cost. The team wants a chat window that answers those questions, declines to wander into unrelated subjects, and produces a real price at the end.

Anthropic's customer support agent guide for Claude Platform covers this kind of build. It shows how to make a customer support chatbot with Claude that answers product questions, stays on topic, and generates quotes through tool use, meaning that Claude requests a call to a quote generation API and works the result into its reply. The guide's worked example is car insurance, so the bicycle team can adapt it by substituting its own products. Following it takes a Claude API key and Python 3.10 or later.